**Q: I lead a dev team, and our AI pilots never seem to get past the demo stage. A colleague told me Mizuho's talk at Code with Claude has real cases of getting further than that, and that it isn't only an executive's view. Was she right?**

Yes, going by the session description. Mizuho Financial Group's session offers real examples of moving beyond PoCs, meaning proofs of concept. Four things are named as the means: Claude Code, Skills, MCP and a custom harness. On the viewpoint she was also correct, because the material is presented from both management and development-floor perspectives. The speakers, Tatsuto Fujii and Kentaro Someya, give these examples alongside a walk-through of the AI Oriented Architecture (AIOA) and agent platform that they built to meet financial-grade governance and auditability.